Background noise keeps interrupting a neighborhood association's monthly online meeting. The volunteer who built the association's meeting page wants three buttons: one to silence a single person, one to silence everyone, and one to post a greeting to the whole room.

His page uses the Zoom Meeting SDK for Web in Client View, the full-page integration driven by the `ZoomMtg` object. The zoom-meeting-sdk-web skill in the Zoom plugin of Anthropic's knowledge-work-plugins repository shows a method for each button. `ZoomMtg.mute` takes a `userId` and `mute: true` for one participant. `ZoomMtg.muteAll` takes `muteAll: true` for the whole meeting. `ZoomMtg.sendChat` takes a `message` and a `userId`, and a `userId` of `0` addresses everyone.

```javascript
ZoomMtg.mute({ userId, mute: true });
ZoomMtg.muteAll({ muteAll: true });
ZoomMtg.sendChat({ message: 'Hello!', userId: 0 }); // 0 = everyone
```